An agent on a cron schedule has nobody to answer permission prompts. Two Claude Agent SDK permission modes suit that situation in different ways. One lets a model classifier decide on each call while the run is under way, without routine prompts; that is `auto`. The other never prompts and rejects every call that the allow rules did not approve in advance; that is `dontAsk`. For a tool surface that stays exactly as configured, the Python scheduled repository reviewer in the Claude Cookbook sets `permission_mode="dontAsk"` on `ClaudeAgentOptions`.